What should a Java application keep after it provisions an agent for Claude Managed Agents (beta)? It keeps the ID. Agents persist, so the second, tenth and hundredth session can all point to the same one, and none of them needs a new agent. The value to save is the one that comes back from `client.beta().agents().create` in the Anthropic Java SDK. Each subsequent call to `client.beta().sessions().create` is handed that saved value, for instance through `.agent(agent.id())`.